**Q: I thought every tool definition Claude uses had to be loaded into its context at the start. Can it really pick up new tools partway through a conversation?**

Yes, through dynamic tool loading. As the Claude Cookbook recipe "Tool search with embeddings" (November 24, 2025) describes it, tool definitions are returned inside tool results using Claude's tool search feature, so Claude can discover new tools mid-conversation and use them immediately. The recipe's Python loop answers a `tool_search` call with a `tool_result` whose content is `tool_reference` blocks. A beta header enables tool definitions in tool results:

```python
response = claude_client.messages.create(
    model="claude-sonnet-5-5",
    max_tokens=1024,
    tools=TOOL_LIBRARY + [TOOL_SEARCH_DEFINITION],
    messages=messages,
    extra_headers={"anthropic-beta": "advanced-tool-use-2025-11-20"},
)
```

Here `TOOL_LIBRARY` holds the application's tools, and `TOOL_SEARCH_DEFINITION` defines `tool_search`.